Someone holding a bond portfolio may need prices for all of it, risk metrics aggregated across it, a projection of its cashflows and a scenario analysis. The LSEG plugin, which brings LSEG's market data and analytics into Claude, combines these four tasks into one step. The Fixed Income & Rates workflow that does so is called Portfolio Review.